**Q: Is there a way to make Claude call some tool on every request without hardcoding which one?**

Yes. In the Claude API, pass `tool_choice={"type": "any"}` to `client.messages.create`. The `tool_choice` parameter controls how Claude selects among the tools you provide. With `any`, a tool call is mandatory, and the choice of tool is left to Claude. In the Anthropic Python SDK, where `client` is an `Anthropic()` instance and `tools` and `messages` hold your tool definitions and conversation:

```python
response = client.messages.create(
    model="claude-haiku-5-5",
    max_tokens=4096,
    tools=tools,
    tool_choice={"type": "any"},
    messages=messages,
)
```

Check your model first. `any` counts as forced `tool_choice`, which Claude Haiku 5.5 (`claude-haiku-5-5`) accepts. Claude Opus 5.5, Claude Sonnet 5.5, and Claude Fable 5.1 reject it with a 400 error.